# How to open and close an interactive `org:admin` session with the `ant` CLI

The Claude Admin API (`/v1/organizations/*`) manages an Anthropic organization, and some of its endpoints, such as service accounts and federation rules, accept only an OAuth token with the `org:admin` scope. A person at a terminal gets that token by logging in with the `ant` CLI. Do it under a profile reserved for the purpose, so that routine commands don't run with elevated access.

```bash
ant profile list
ant auth login --profile admin --scope "org:admin" --base-url https://api.anthropic.com
ant profile set base_url https://api.anthropic.com --profile admin
unset ANTHROPIC_BASE_URL
export ANTHROPIC_AUTH_TOKEN=$(ant auth print-credentials --profile admin --access-token)
```

1. Write down the profile that `ant profile list` marks with `*`. You return to it later.
2. Log in. The `profile set` line follows because a profile that already exists keeps the base URL of its first login.
3. Clear `ANTHROPIC_BASE_URL` before the export. If the variable names a proxy or gateway, that host would otherwise receive the admin token.
4. Export the token. It is short-lived, so when a call returns 401, run the `export` line again. Leave `ANTHROPIC_API_KEY` unset in this shell, because the SDK and CLI use the API key when both variables are set.

## Closing the session

Run `unset ANTHROPIC_AUTH_TOKEN`, then `ant profile activate` with the profile from step 1. If nothing was marked, or `admin` was, choose another profile. When no other profile exists, `env -u ANTHROPIC_BASE_URL ant auth logout --all` is the exit, and it removes every profile and credential.

Finally, if `ANTHROPIC_BASE_URL` had a value, restore it or close the shell. Calls from this shell bypass the proxy or gateway until you do.